**Q: Just installed a couple of Claude for Legal plugins and there's a long list of integrations. Which should I hook up first?**

Connect a research tool before anything else; that is the advice in the Claude for Legal README (anthropics/claude-for-legal). Every plugin ships with legal research connectors already configured: CourtListener, Trellis, Descrybe, Solve Intelligence and others, depending on the practice area. A connector is an MCP server that links Claude to a data system, and you authorize these once. From then on, the README says, Claude pulls from authoritative sources and verifies its citations against current databases instead of relying on training knowledge. It adds that the connectors are what make the citations trustworthy.